**Two shapes of organization in grant-rfp-writer**

The grant-rfp-writer skill in Anthropic's Small Business plugin distinguishes the nonprofit from the contractor, using a made-up example for each. Riverbend Literacy Council, a four-person nonprofit running adult reading programs, has a profile heavy on program outcomes, 501(c)(3) status, board composition, audit and foundation relationships; outcome data and a credible theory of change win for it. Okonkwo Mechanical, bidding public-facility HVAC work, has a profile heavy on NAICS codes, bonding capacity, past performance on comparable contracts, licensed staff and set-aside certifications; past performance on similar-size, similar-scope jobs wins for it.